The `--debug` flag of `ant`, the command-line interface for the Claude API, prints the exact HTTP request that a command sends and the exact HTTP response that comes back. Both sides are shown in full, meaning headers as well as body. API keys are the exception, because the CLI redacts them in this printout.

```bash
ant --debug beta:agents list
```

This invocation lists agents as usual and also prints the underlying HTTP exchange.